**Managing the life of a memory store**

Persistent agent memory in Claude Managed Agents (beta) lives in stores that a developer can make, look up, change, enumerate, freeze, and remove. Each of those tasks maps to a named operation. Making a store is `create`, fetching one is `retrieve`, and modifying one is `update`. Enumerating the workspace's stores is `list`, turning a store read-only is `archive`, and removing it permanently is `delete`.